**L'Oréal's path from traditional AI to agents built on Claude: a timeline**

The Claude Platform case study on L'Oréal gives one calendar date, 2023. The remaining stages below are undated.

**Before 2023.** L'Oréal spent years developing and deploying traditional AI applications.

**2023.** The company's generative AI journey began. It needed to spread AI capabilities across its global workforce while maintaining security, governance and business value, and it faced the challenge of letting employees analyze data with neither technical expertise nor a custom dashboard per inquiry.

**Model selection.** L'Oréal picked Claude after rigorous testing across its use cases. Conversational analytics, where employees ask data questions in natural language, received extensive hands-on testing. Thomas Menard, Head of Agentic Platform and LAB, said that auto evaluation capabilities such as LLM as a judge (one language model grading outputs) had many times proven the superiority of Claude models for various use cases, particularly the most complex.

**Successive models.** By Menard's account, L'Oréal's tests proved "Claude 3.7, then 4 and now 4.5 Sonnet" to be by far the most capable and advanced models for driving sub-agents to fulfill user needs.

**Adoption at the time of the case study.** The internal AI platform, with Claude deployed across it, counted 44,000 unique users monthly, 33,000 weekly and 15,000 daily. Together they produced 2.5 million messages a month across multiple models.

**Plans.** L'Oréal regarded agentic AI as still at an early stage inside the company. It planned to expand its agentic capabilities and deepen its partnership with Anthropic. In Menard's words, "The rise of Agentic is starting to be built and we count on Anthropic models to put us at the forefront of Beauty Tech."